A marathon registration site stores its entrant layout in a file full of validation rules. The Python developer has been deleting the rules that the Claude API doesn't support and retyping them by hand as notes on each field.

`transform_schema()`, from the `anthropic` Python package, does that job for Claude structured outputs, the feature that makes a response follow a JSON schema. It moves unsupported constraints into field descriptions. It accepts a JSON schema or a Pydantic model. Whereas `client.messages.parse()` sends a request, this function only returns the transformed schema, so she can read and edit it first.

```python
import json
import anthropic
from anthropic import transform_schema

with open("entrant.json") as f:
    schema = transform_schema(json.load(f))
# edit schema here if needed

response = anthropic.Anthropic().messages.create(
    model="claude-opus-5-6",
    max_tokens=1024,
    messages=[{"role": "user", "content": "Extract: Ana Lee, 34, half marathon."}],
    output_config={"format": {"type": "json_schema", "schema": schema}},
)
```